Three to five investment highlights, a table of revenue, EBITDA and growth rates, and a brief note of notable risks form much of an executive summary for a financial data pack. The company itself is described in 2-3 sentences covering its business model, its products or services and its geography, and transaction context is added only where it applies. This outline for a concise summary is Step 6.1 of datapack-builder, a skill in the investment-banking plugin of Anthropic's financial-services GitHub repository.